The director of a community theater wants every message to ask readers to buy tickets, donate, volunteer and follow the company online. When she drafts the series with the email-sequence skill from Anthropic's Marketing plugin (knowledge-work-plugins repository), its instructions point to a narrower approach. The skill calls for one primary CTA, or call to action, per email. That CTA is given as two things: the button text and its destination. A secondary CTA is allowed only if it is appropriate for the sequence stage. In her case, one email might carry a ticket button leading to the ticket page, with the donation request taking the primary spot in a different email. She can tell Claude which CTAs or landing pages to link to, since the skill accepts those as optional context.